**Putting a web-research question to a multiagent team**

Once an orchestrator and its workers exist in Claude Managed Agents (beta), the team needs somewhere to run and something to answer. The Claude Cookbook orchestrator-pattern notebook provides a cloud environment named `research-fanout` whose networking is unrestricted, ties a session to the orchestrator's ID and that environment, and posts the question text as an event of type `user.message`. In the Anthropic Python SDK, that last step is `client.beta.sessions.events.send`.

```python
# client = anthropic.Anthropic(); orchestrator is the existing orchestrator agent
betas = ["managed-agents-2026-04-01"]
question = "Find the current private-vehicle entrance fee for each park, verified on nps.gov."

env = client.beta.environments.create(
    name="research-fanout",
    config={"type": "anthropic_cloud", "networking": {"type": "unrestricted"}},
)
session = client.beta.sessions.create(
    agent=orchestrator.id,
    environment_id=env.id,
    budget={"type": "limit", "max_list_cost": {"currency": "USD", "amount": "1000"}},  # $10
    betas=betas,
)
message = {"type": "user.message", "content": [{"type": "text", "text": question}]}
client.beta.sessions.events.send(session.id, betas=betas, events=[message])
```